Linked billing, a beta feature of Claude Platform OAuth, lets you pick the payer separately on each Claude API request. One request for a linked customer can go on the bill of their Claude organization, and the next can go on yours. There is one exception. If Anthropic has limited your organization to billing customers, paying yourself is not an option, and the customer must be billed.